**Q: My `POST /v1/environments` call failed. The HTTP status alone doesn't tell me much. Is there a more specific reason somewhere in the response?**

There can be. Create Environment, a beta endpoint of the Claude API, fails in two kinds of ways. Like any method, it can return the general HTTP errors. It also has its own endpoint-specific codes, which arrive in the response body as the value of `error.details.error_code`. Read that field to tell failures apart:

| `error.details.error_code` | HTTP status |
|---|---|
| `claude_code_key_creator_not_member` | 400 |
| `organization_on_hold` | 400 |
| `environment_create_disabled` | 403 |

Two of these codes share status 400, so the status alone cannot distinguish them. Have your error handling check `error.details.error_code`, and keep a fallback path for the general HTTP errors.